Lucía tutors maths after school and has almost no budget for marketing. She wants a simple website now, and perhaps a web address in her own name later. Before she starts, she needs to know which parts would cost money.

For WeInc's Copy Any Design plugin in the Claude marketplace, the listing draws the line clearly. Making the copied site and publishing it on its weinc.app address is free, and so is creating the WeInc account that the plugin needs. Two things belong to a paid WeInc plan: using one's own domain, and removing the WeInc badge. Lucía can therefore share a link to a design she likes, have it rebuilt with her name and words, and go live at a weinc.app address with the badge in place, all without paying. The address in her own name would require the paid plan.